# The "Ask Claude" App Intent in Claude for iOS

"Ask Claude" is the App Intent that Claude for iOS provides, and its purpose is to let a person put a question to Claude or assign it a task without opening the Claude app. It belongs to a set of four iOS integrations. The others are the ability to use the same intent within iOS Shortcuts, the Claude widget, and the "Analyze Photo with Claude" control. Each of them is available on iOS 18 and above.

The intent stands alone, so no shortcut has to be built before using it. It can be reached from four places: Spotlight search, Siri, the Share menu, and any app that supports iOS intents.

Three of these entry points match three ways of supplying a request:

- **Existing text.** A person selects text and uses the Share menu to send it directly to Claude.
- **Siri.** A person asks Siri to "Ask Claude," and Siri then prompts for the message.
- **Typing.** A person types "Ask Claude" in Spotlight search to send a query quickly.

A student who meets a dense paragraph in a reading might use the first route, since the words are already on screen. The same student with a fresh question in mind might use Siri or Spotlight instead.

Whichever entry point is used, the model that answers is the default model the person sees on opening the Claude app. That rule also applies when "Ask Claude" runs as an action inside a shortcut, so a look at the Claude app shows which model will handle the request.